**Getting a boolean mask of single-cell outliers**

A boolean mask can be obtained in two ways during single-cell QC: by MAD-based outlier detection with `detect_outliers_mad(adata, metric, n_mads, verbose=True)`, or by a hard cutoff with `apply_hard_threshold(adata, metric, threshold, operator='>', verbose=True)`. Computing the QC metrics and annotating the AnnData object is the job of `calculate_qc_metrics(adata, mt_pattern, ribo_pattern, hb_pattern, inplace=True)`. All three live in `qc_core.py`, which belongs to single-cell-rna-qc, a Bio-Research plugin skill in Anthropic's anthropics/knowledge-work-plugins repository.